**The `global` default for Claude Models on Google Cloud (Anthropic managed)**

Claude Code puts `global` as the location in request URLs for Claude Models on Google Cloud (Anthropic managed) unless another Google Cloud location is supplied through `ANTHROPIC_GOOGLE_CLOUD_LOCATION`. The project ID for this offering comes from `ANTHROPIC_GOOGLE_CLOUD_PROJECT`. A similar-looking variable, `ANTHROPIC_VERTEX_PROJECT_ID`, is for Google Cloud's Agent Platform requests instead. This `settings.json` fragment sets both values with placeholders.

```json
{
  "env": {
    "ANTHROPIC_GOOGLE_CLOUD_LOCATION": "your-location",
    "ANTHROPIC_GOOGLE_CLOUD_PROJECT": "your-project-id"
  }
}
```